Spotting usage patterns and tracing a problem both depend on having history. For Claude in Microsoft Foundry, that history comes from logging set up within the customer's Azure subscription. Switching it on leaves Microsoft's and Anthropic's access to content limited to what billing and service operation need. As for how much to keep, Anthropic's recommendation is a rolling log of at least 30 days.